**Gaps in Claude Tag's credential-minting block**

The credential-minting block (**Block requests that mint new credentials** on a Claude Tag federated Google Cloud identity) is best effort. It may not catch some calls that create or read keys, passwords, or tokens, or that change who has access. For example, on services that it doesn't refuse entirely, it doesn't check tool calls to Google's Model Context Protocol (MCP) endpoints, and those calls can do the same thing as a refused request.